Each month a civic-news nonprofit turns council meeting minutes from forty towns into one digest, using Claude Managed Agents. The developer has a patch ready that shortens the agent's instructions, on the theory that they drive the cost.

One check comes before the patch: does this agent start dynamic workflow runs? With dynamic workflows, the agent writes a workflow, and that workflow starts the run's agents, which spend tokens of their own. If the digest agent works this way, the developer reads the workflow that it wrote before changing either the agent or the application code around it. Otherwise the patch is designed without knowing which agents the run starts.

The read is not free. Unlike Usage and Cost Analytics API report reads, which consume no tokens, reading the workflow is a paid model call, so the spend needs approval first.